**An unattended Claude Code job that stops at a spending cap**

A CI job configured to wait out capacity errors can still give up on a `429`. Two spending conditions cause this for requests outside fast mode: a usage-credit spend limit has been reached, or a gateway's spend cap, the kind that resets on a schedule, has been hit. From v2.1.239 onward, Claude Code ends its retries in both situations. They are exceptions to the retry watchdog, the persistent retrying that `CLAUDE_CODE_RETRY_WATCHDOG=1` turns on.